**What to call an AI system that carries out a whole coding task**

When an AI system can grasp the context of a task, plan how to approach it, and then carry out the entire coding job with minimal human oversight, it is working as an autonomous coding agent. Anthropic, in its guide to scaling agentic coding across an organization, calls such systems agentic coding tools. In the guide's view, they represent a leap past traditional AI code generation.